`GET /v1/compliance/transparency_log/consistency` takes two query parameters in the beta Access Transparency transparency log of the Compliance API. The integer `from` is required and gives the tree size of the earlier signed checkpoint you hold. The string `organization_id` is optional. Valid values of `from` run from 1 through the latest checkpoint's tree size, both ends included. Anything outside that range gets `400`, and the top value, equal to the latest tree size, gets the empty proof.